**A chart that exists only as an image**

An analyst has a sales chart saved as a picture and wants Claude Sonnet 5.6 to describe what it shows. Sending the image to Claude works, since the model can read and analyze images it receives, as can every other current Claude model. The Claude Platform name for this capability is vision. A project that needs more can look at the platform's other features, among them thinking, web search, file handling, streaming, prompt caching, fast mode and computer use.